Each customer of a survey builder designs a form, and the app turns it into a JSON schema for Claude Sonnet 5 to fill from free-text answers. The first submission to a new form lags, and later ones are quicker. The team is weighing a move to Claude Sonnet 5.6.

The lag comes from structured outputs on the Claude API: a new schema incurs a one-time compilation cost, and subsequent requests with the same schema use a 24-hour cache. Every newly designed form pays that cost on its first request.

The move changes this picture. Claude Sonnet 5.6 and Claude Opus 5.6 can compile the same JSON output schema again on a later request, so a slow reply is not limited to the first one. Compiling often can also return a 429 or 529, and the app's error handling should expect both status codes on these two models.